**Response shape of List Federation Issuers**

List Federation Issuers, the Claude API endpoint `GET /v1/organizations/federation_issuers`, returns an object with two fields. `data` is an array of `FederationIssuer` objects, the federation issuers on the current page. `next_page` is a string or null: an opaque cursor for the next page, or null if there are no more results. This example is shortened to a few issuer fields:

```json
{
  "data": [
    {
      "id": "fdis_01SDCCSbTxrXDpWc1phhtcfK",
      "name": "github-actions",
      "type": "federation_issuer"
    }
  ],
  "next_page": "next_page"
}
```